An adapter author writes a precomputed figure for a version of a hillclimb eval, opens `report.html`, and finds a different number. The likely cause is that the same metric appears in `examples[].results`. In that case the UI computes the value from the rows and disregards the written one. Only summary-only metrics, those absent from the row results, are honored in this `{ [metric_id]: number }` map, which the hillclimb/v2 schema for `state.json` calls `Variant.metrics`.